Finding software and startups from inside Claude is the theme of four tool names in one marketplace listing. Two of them contain the word "search", namely `search_launches` and `semantic_product_search`. The other two start with "find": `find_alternatives` and `find_investable_startups`. These search and discovery tools are part of the Product Hunt plugin, which lists 18 tools in total.